**Zoom plugin, React transcription example: how are the event listeners attached and removed?**

A single `useEffect` in the `LiveTranscription` component (Zoom Video SDK for Web) handles both. It registers `handleCaption` for `caption-message`, the event that delivers transcribed text, and `handleEnable` for `caption-enable`, the event that reports captions switching on or off. The cleanup function it returns passes those same handler references to `client.off`. Both handlers are defined inside the effect.

```typescript
useEffect(() => {
  // handleCaption and handleEnable are defined here
  client.on('caption-message', handleCaption);
  client.on('caption-enable', handleEnable);

  return () => {
    client.off('caption-message', handleCaption);
    client.off('caption-enable', handleEnable);
  };
}, [client, transcriptionClient, interimMap]);
```

The dependency array lists three values: `client`, `transcriptionClient` and `interimMap`.